Before adding a Minecraft map tool to Claude, a volunteer who runs a library's weekend gaming club wants to know whether the people who built it are who they say they are.

The Claude marketplace answers this with a developer tier shown on the plugin's listing. Real City Map Design for Minecraft, made by Pagespool, carries the tier Verified. In the marketplace's words, "Verified plugins come from developers whose identity Anthropic has verified." So the volunteer can read the label as meaning that Anthropic has verified Pagespool's identity.

The label concerns who the developer is. It doesn't make the plugin an official Minecraft product: the same listing states that it is not approved by or associated with Mojang or Microsoft. The plugin's purpose, as listed, is to give a Minecraft world with a named town's real streets, houses and hills.